**The inner iframe in Claude Desktop's Developer Tools**

The inner iframe is where Claude Desktop loads an MCP App, the app that accompanies a Model Context Protocol (MCP) tool call in a conversation. Claude Desktop nests one iframe inside another, and the app is the content of the nested one. To reach it, open Developer Tools, inspect the tool call element, and look for an iframe that sits inside a second iframe.